**One token per student, or one for the school**

A tutoring platform runs agents on a self-hosted Claude Managed Agents server, with a model gateway that takes short-lived tokens. Its developer has built the callback for the `oauth_exchange` credential supplier, which returns an assertion (a signed statement) that the server exchanges for a gateway token. They wonder whether one token can serve many sessions.

The callback decides in its reply. It answers with status `200` and a body like this:

```json
{ "assertion": "<signed JWT>", "reuse": "session" }
```

The `reuse` field controls which sessions may use the token. `session` is the default and restricts it to the session named in the request. That fits a token naming one user, such as an individual student.

With `deployment`, sessions share the token. Return that value only when the token names your organization and no person. If the tutoring platform's tokens identify students, it should keep `session`.